`advisor` keeps its stored value when an update omits it, provided that the Claude Managed Agents (beta) agent already has the `multiagent_20261001` type. The same holds for `subagents` and `workflows`. Removing the advisor, the model that the primary thread consults for guidance, therefore takes an explicit value:

```json
{
  "multiagent": {
    "type": "multiagent_20261001",
    "advisor": { "type": "disabled" }
  }
}
```

The other two settings need not be resent. The update that first moves an agent from `coordinator` behaves differently and replaces the whole block. Amazon Bedrock has neither this type nor advisors.